After checking the spelling three times, the author of an esports statistics bot still cannot see why thinking `display: "updates"` is refused. The bot calls `claude-fable-5-1` through Amazon Bedrock (bedrock-runtime) and should show viewers the notes Claude writes between tool calls.

The value is spelled correctly, but it belongs to the progress updates beta. A request that lacks `thinking-display-updates-2026-08-18` gets the same 400 `invalid_request_error` that any unknown `display` value would cause, so the failure looks like a typo.

On Amazon Bedrock (bedrock-runtime), the beta is sent in the `anthropic_beta` array of the request body:

```json
{
  "anthropic_beta": ["thinking-display-updates-2026-08-18"]
}
```

This fragment goes alongside the request's other fields. With the beta present, `"updates"` is a valid value, and each `thinking` block that has text is a progress update.